**Encryption keys: role, page selection and the one-day mark**

**Encryption keys** may be absent from the Claude Console while a platform is setting up Enterprise Frontier Safeguards (EFS) for its customers. Two checks come first: you need the Organization Admin role, and **Organization** must be selected on the **Data retention** page. Should the control still be missing a day after you got access to EFS, ask your Anthropic account team or contact support.